Open Questions is the part of a product requirements document that the write-spec skill, in Anthropic's product-management plugin, reserves for questions needing answers before or during implementation. The skill tells Claude to tag each one with who should answer it: engineering, design, legal, data or stakeholder. Claude also distinguishes blocking questions, which must be answered before starting, from non-blocking ones, which can be resolved during implementation.